An aquarium runs its exhibit-sign writer, its feeding-schedule display and its pump dashboard in one Kubernetes namespace called `exhibits`, on a k3s cluster. The developer wants the sign writer, and neither of its neighbors, to reach Claude.

Workload Identity Federation (WIF) handles this through the subject in its federation rule. Each pod's projected token carries a `sub` claim of the form `system:serviceaccount:<namespace>:<service-account>`, and the rule's `subject_prefix` is matched against it. Spelling out the whole value and leaving off the trailing `*` fixes both the namespace and the service-account name:

```json
"match": {
  "subject_prefix": "system:serviceaccount:exhibits:sign-writer",
  "audience": "https://api.anthropic.com"
}
```

A trailing `*` turns the value into a prefix match. `system:serviceaccount:exhibits:*` would admit the feeding display and the dashboard as well, which is right only if every service account in the namespace should map to the same Anthropic service account.